Developers who keep their designs in Figma and want Claude to have those designs available while working in Claude Code need a bridge between the two. Claude Code connects to outside services by way of Model Context Protocol (MCP) servers, and an existing one covers this case. The server that makes Figma designs visible to Claude is called figma-context-mcp.